**Code review: one line of a Bedrock finetuning dataset**

A teammate is preparing data to finetune Claude on Amazon Bedrock, following the August 2024 Claude Cookbook tutorial for Claude 3 Haiku. The dataset is a JSONL file, meaning one JSON object per line, and this line came up for review:

```json
{"id": 17, "messages": [{"role": "assistant", "content": "Hello"}, {"role": "user", "content": "Hi"}, {"role": "user", "content": "What is 2 + 2?"}]}
```

**Remove `id`.** Extraneous keys are not allowed. A line carries `messages` and, if you want one, `system`.

**Leaving out `system` is fine.** That field is optional.

**Fix the opening turn.** The first message must come from "user", and this one comes from "assistant".

**Fix the closing turn.** The last message must come from "assistant", and this example ends on a user question.

**Fix the back-to-back user turns.** User and assistant messages must alternate.

**The count passes.** An example needs at least two messages, and this one has three.

A corrected line satisfies all the rules:

```json
{"messages": [{"role": "user", "content": "What is 2 + 2?"}, {"role": "assistant", "content": "4"}]}
```

For a reference to compare against, the tutorial comes with a sample "JSON Mode" dataset that teaches a model to answer every question with JSON. This Python snippet loads it line by line and prints the first example:

```python
import json

sample_dataset = []
dataset_path = "datasets/json_mode_dataset.jsonl"
with open(dataset_path) as f:
    for line in f:
        sample_dataset.append(json.loads(line))
print(json.dumps(sample_dataset[0], indent=2))
```